**Capital account roll-forward in nav-tieout: what's the formula?**

Anthropic's nav-tieout skill (statement-auditor plugin, anthropics/financial-services repository) recomputes a limited partner's (LP's) capital account like this:

```
Beginning capital (prior statement ending)
  + Contributions (capital calls paid this period)
  − Distributions (cash + in-kind)
  + Allocated net income / (loss)
      = LP% × (realized + unrealized P&L − management fee − fund expenses)
  − Carried interest allocation (if crystallized this period)
Ending capital
```

Beginning capital is the ending figure on the prior statement. Contributions, meaning capital calls paid in the period, are added. Distributions are subtracted, and they count both cash and in-kind amounts. The LP's allocated net income or loss is then added. Carried interest is conditional: it is deducted only if it crystallized during the period. What remains is ending capital.